Noah is a platform engineer at a media company that uses Claude through Google Cloud. He needs to end a transcription-review job running on the company's own workers and is unsure where the project and workspace belong in the request.

On Google Cloud (Anthropic managed), both go in the URL. The beta Stop Work endpoint, which stops a work item (a unit of work in a self-hosted environment), is called like this:

```bash
curl https://claude.googleapis.com/v1/projects/$ANTHROPIC_GOOGLE_CLOUD_PROJECT/locations/global/workspaces/$ANTHROPIC_GOOGLE_CLOUD_WORKSPACE_ID/invoke/v1/environments/$ENVIRONMENT_ID/work/$WORK_ID/stop \
    -H 'Content-Type: application/json' \
    -H 'anthropic-version: 2026-10-21' \
    -H 'anthropic-beta: managed-agents-2026-04-01' \
    -H "Authorization: Bearer $(gcloud auth application-default print-access-token)" \
    -d '{}'
```

The host is `claude.googleapis.com`, the location is `global`, and the usual API path follows `/invoke`. Noah authenticates with a bearer token printed by `gcloud auth application-default print-access-token`. The empty body gives a graceful shutdown.